**Q: People in our sessions keep passing the host role around and renaming themselves. How would a Linux Zoom Video SDK bot keep track of that?**

Three callbacks cover it in the `BotDelegate` class of the Zoom plugin's session-join example, in the anthropics/knowledge-work-plugins repository. `onUserHostChanged(IZoomVideoSDKUserHelper*, IZoomVideoSDKUser*)` prints the new host's name. `onUserManagerChanged(IZoomVideoSDKUser*)` prints the user's name along with the result of `isManager()`. `onUserNameChanged(IZoomVideoSDKUser*)` prints the new name. Each one null-checks the user pointer before reading from it, as the manager handler shows:

```cpp
void BotDelegate::onUserManagerChanged(IZoomVideoSDKUser* pUser) {
    if (pUser) {
        printf("[EVENT] Manager changed: %s (Is Manager: %s)\n",
              pUser->getUserName(),
              pUser->isManager() ? "Yes" : "No");
    }
}
```